**Escalating a conversation without losing its reasoning**

An application might start a task on Claude Haiku 5.5 and hand it to Claude Opus 5.6 partway through. The reasoning done so far survives that handoff. It also survives when the starting point is Claude Sonnet 5.6, Claude Opus 5.5, or an older model in any of those three classes. From Claude Fable or Claude Mythos, the version decides: Claude Fable 5.2 and Claude Mythos 5.2 carry over, and other models in those families don't. These are the carryover rules for a model switch to Claude Opus 5.6 in the Messages API.